Between `North` and `South` in a solar installer's Claude spend by sales region sits an entry nobody defined, beginning with `anthropic:unknown`. The operations developer wants to know whose spend it is.

That text comes from the Usage and Cost Analytics API's reports by project and project tag (beta, header `analytics-usage-cost-2026-08-24`). A `tags.claude_apps` value, which is a chat or session tag, starts with `anthropic:unknown` when a member's Claude app sends a value that matches none of the tag's values.

A second request identifies who to ask. Filter by the text that the row shows, and group by `actor` in place of the tag. The resulting rows point to the members behind that usage, and the developer can ask them for the right region. This case differs from a `null` value, which marks usage with no tag value at all.